**Q: Turned on `ocsf_json_enabled` with OpenShell 0.1.2's docker driver. No log file. Why?**

The openshell-policy reference in anthropics/claude-quickstarts hit the same thing running on Docker Desktop on Apple silicon. The setting is meant to write OCSF audit events to `/var/log/openshell-ocsf.*.log`, but the sandbox's supervisor container runs on a read-only root and could not create that file, and the workload container could not either. Nothing reached disk. The reference's audit collector, `agentpolicy collect-audit`, reads the gateway's stream instead, following the decisions that each sandbox supervisor sends to the gateway. Where a supervisor does write the JSON files, `agentpolicy ingest-ocsf` stores them.